**In-Meeting Apps guide (Zoom plugin)**

In-Meeting Apps is a use-case guide inside the Zoom plugin, which lives under `partner-built/zoom-plugin` in Anthropic's `knowledge-work-plugins` GitHub repository. Its subject is building Zoom Apps that run inside the Zoom client while a meeting is taking place. These apps appear within the meeting interface, where participants can interact with them. Polls, games and collaboration tools are the examples it names. The file is `skills/general/use-cases/in-meeting-apps.md` within the plugin directory.